Five default branches (draft the X, escalate, get more facts, watch and wait, something else) form the next-steps decision tree that closes an infringement triage, and the choice among them is left to the lawyer. Claude treats the defaults as a starting point and adapts them to the triage's results. The tree is defined under `## Outputs` in the CLAUDE.md of the ip-legal plugin, and the closing instruction comes from that plugin's infringement-triage skill in Anthropic's claude-for-legal repository.